No exception was raised, the `for` loop simply ran out, and a seed-catalogue builder published a planting guide that stops at the letter M. Its developer had placed the publish step directly after the loop.

A Claude Managed Agents SSE (server-sent events) stream can fail, and it can also close with no error before the turn is over. Running out of events proves nothing about the agent's progress. The Python client should reconnect with `client.beta.sessions.events.stream(session_id=session.id)` until it reads a status that ends the turn:

```python
def ends_turn(event) -> bool:
    if event.type == "session.status_idle":
        return event.stop_reason.type != "requires_action"
    return event.type == "session.status_terminated"
```

An idle status with `requires_action` does not count, because the session is then waiting on the client. A reopened stream delivers only events that occur after it opens, while `client.beta.sessions.events.list(session_id=session.id)` lists the session's events.